Text in a `reply` field doesn't prove that a Claude Managed Agent finished. A half-finished preamble may be all there is when the session is gone (`terminated`), a response was refused, for instance by a safety classifier (`refusal`), the cap was hit (`budget_reached`), the agent gave up (`retries_exhausted`), or it awaits a tool approval or custom tool result the server has no way to provide (`requires_action`). An agent still at work yields `timeout`. Only `status: "idle"` marks a completed turn in the `wait_for_idle` tool of the TypeScript MCP server quickstart in anthropics/claude-quickstarts.